A genealogy research helper on Claude Haiku 5.5 keeps long sessions small with home-made code that summarizes early turns and resends recent ones. That breaks preserved thinking, the Claude API check that replayed `thinking` blocks match the conversation that produced them. The developer is willing to replace the scheme and asks what with.

Two alternatives apply to keep-tail schemes like this one and to background schemes that swap a summary in later.

The first is server-side compaction or context editing, where the product can use them. The check compares the conversation as it was sent, so the API's own threshold compaction and context editing never count as edits.

The second is simple compaction: send the summary plus the new turn and replay nothing older. No earlier thinking block is resent, so none can mismatch.